`VideoCanvasManager` is a C++ class defined in the Zoom plugin's Windows video-rendering example for the Zoom Video SDK, in Anthropic's `knowledge-work-plugins` repository. Its constructor takes a parent window handle (`HWND`) and a pointer to the SDK (`IZoomVideoSDK*`). Five public methods cover subscribing to self video, subscribing to and unsubscribing from a remote user, cleanup, and layout.

```cpp
class VideoCanvasManager {
public:
    VideoCanvasManager(HWND parentWindow, IZoomVideoSDK* sdk);
    ~VideoCanvasManager();

    void SubscribeToSelf();
    void SubscribeToUser(IZoomVideoSDKUser* user);
    void UnsubscribeFromUser(IZoomVideoSDKUser* user);
    void UnsubscribeAll();
    void UpdateLayout();
```